A logistics company runs its route-planning service on AWS, while a sister team builds warehouse tools on Google Cloud. Both want an agent that reads their repositories and opens pull requests, and the platform lead needs to know where that works and how mature it is before planning around it.

GitHub access is part of Claude Managed Agents, which is in beta under the beta header `managed-agents-2026-04-01`. It is offered on three platforms, with beta status on each one:

- Claude API
- Claude Platform on AWS
- Claude Models on Google Cloud (Anthropic managed)

So the routing team can use Claude Platform on AWS and the warehouse team can use Claude Models on Google Cloud (Anthropic managed). In the Python SDK, the calls sit under the beta namespace: `client.beta.agents.create` defines the agent, and `client.beta.sessions.create` starts a session that mounts a repository.